That engineers matter more, not less, is an argument made in a session about a cardiologist who built clinical workflow tools with Claude as coding partner and embedded AI. Its listed subjects also include integration with electronic health record (EHR) systems and HIPAA, and it follows the whole path that starts with a clinical frustration and ends with shipped software. The session is the Code with Claude one on PostVisit AI, listed on claude.com.